Webhook requests with a wrong signature are rejected with status 401 and the text `invalid_signature` in the partner-built Zoom plugin's chaining example. To pass, the `x-zm-signature` header must equal `v0=` followed by an HMAC-SHA256 hex digest. That digest uses `ZOOM_WEBHOOK_SECRET` as its key and covers a string made of `v0`, the `x-zm-request-timestamp` header value and the raw request body, separated by colons. The function that performs the comparison is `verifySignature`.

```js
if (!verifySignature(req)) return res.status(401).send('invalid_signature');
```